**Did step 4 finish on 1.36? The question before repairing the record**

Whether you contact Google Cloud support depends on history. On a self-hosted Claude Managed Agents cluster that hit GKE 1.37.2-gke.1325000 mid-migration and lists both Agent Sandbox API versions, the repair risks leaving a whole resource type unreadable. Support comes first unless step 4 of the `v1beta1` move, the loop that stores objects as `v1beta1`, patched them all on 1.36.3-gke.1767000 or a later 1.36 version. The repair records `v1beta1` as the only stored version (step 5), repeats `kubectl api-versions | grep agents.x-k8s.io` until `v1alpha1` drops out, and continues with the `v1beta1`-only fix. Its name is "Fix the stored versions".